**From fragmented records to eligible cardiology patients**

Determining whether a patient is eligible for an intervention means combining records that sit in fragments, such as clinical notes, lab results, imaging and procedural records. Once those are integrated, precise clinical criteria based on guidelines can be applied to them. According to Anthropic's case study, this is the method used across a broad set of cardiology practices by the AI platform from Qualified Health.